Passing the browser's `OPTIONS` preflight is only part of what Claude for M365 needs from a custom OpenTelemetry collector endpoint, because the response to the `POST` must allow the taskpane's origin too. Both responses therefore include this header:

```
Access-Control-Allow-Origin: https://pivot.claude.ai
```

The preflight response must also permit the request headers that the export sends, meaning `Content-Type` and whatever else you configured, for instance `Authorization`. Those names are listed in `Access-Control-Allow-Headers`.